# Copy-in components in the assistant-ui × Claude Managed Agents quickstart

The assistant-ui × Claude Managed Agents quickstart lives at `managed-agents/assistant-ui` in the GitHub repository anthropics/claude-quickstarts. It is a spreadsheet analyst in a chat window. The assistant-ui library supplies the whole frontend, including the composer, the thread, the sidebar and the tool cards, and one Managed Agent session per conversation serves as the backend.

Part of that frontend is third-party code. The quickstart's `components/NOTICE.md` file identifies four directories and one file as assistant-ui copy-in components, meaning components whose files are copied into the application's own tree:

- `components/assistant-ui/`
- `components/ui/`
- `components/icons/`
- `hooks/`
- `lib/utils.ts`

These files were added the way any assistant-ui app adds them, with the following command, which the notice prints with a trailing ellipsis:

```
npx assistant-ui@latest add thread thread-list ...
```

Because the components sit in the same tree as everything else, a reader could take them for code written for the quickstart. The notice gives different guidance: regenerate or extend them with that command "rather than treating them as this quickstart's source."

The copy-in components also carry their own license. They are distributed under the MIT license, and the copyright line reproduced in NOTICE.md reads "Copyright (c) 2025 AgentbaseAI Inc." That license and that copyright holder apply to the five paths listed above.